Thinking-block stripping can invalidate Claude's prompt cache on the server side. It applies when thinking is enabled on a Claude model that strips thinking blocks from prior turns. The result can be repeated cache writes, visible as `cache_creation_input_tokens` near the full conversation size on every request. Neither payload diffing nor cache diagnostics, the opt-in server-side request comparison, can localize this invalidation, so it has to be identified from the model in use.